"Beta Service" is the label that Anthropic applies to Sign in with Claude, the Claude Platform feature that lets people log in to an application with Claude. The label means prerelease software, provided under the developer's agreement with Anthropic (the Commercial Terms of Service are one example) and under the Service Specific Terms. While the beta lasts, the endpoints, the parameters and the behavior of the sign-in flow can all change, and Anthropic cautions that the feature might not be suitable for production use.